A bakery chain's order-help bot has a prompt in which the owner approved every sentence about cake cancellations and friendly wording. The developer knows the prompt also holds leftovers from an older Claude model. She once asked a chatbot to clean it up, got back a whole new prompt, and couldn't tell what had changed.

The `/claude-api prompt-audit` command in Claude Code gives her something she can check line by line. Its output has three parts:

1. A report of findings: text and settings written for a different model.
2. Proposed edits, shown as a diff.
3. A list of what it deliberately left alone.

She reviews a patch, not a rewrite. In Anthropic's example run on a support-desk prompt, the command left the refund window, the tone requirement, and the quality bar untouched. The third list shows her whether the cancellation rule and the wording were treated the same way.